**Pairing session: finding `diagnostics` in a stream**

Two developers are adding cache diagnostics, which explains Claude API prompt cache misses, to a streaming call in the Anthropic Python SDK. Their first response, `r1`, was already sent with the `diagnostics` object, and `history` holds the earlier messages plus the new question.

*Ines:* We print text as it arrives. Where does the diagnostics result show up?

*Tomas:* On the `message_start` event. That event carries the whole `diagnostics` field.

*Ines:* Do I need to handle that event myself?

*Tomas:* There is a shorter route. Consume the text, then ask for the final message and inspect it like a non-streaming response:

```python
with client.beta.messages.stream(
    model="claude-opus-5-6",
    max_tokens=1024,
    cache_control={"type": "ephemeral"},
    system=SYSTEM,
    messages=history,
    diagnostics={"previous_message_id": r1.id},
) as stream:
    for text in stream.text_stream:
        print(text, end="", flush=True)
    r2 = stream.get_final_message()

if r2.diagnostics is None:
    print("No divergence detected.")
elif r2.diagnostics.cache_miss_reason is None:
    print("Comparison still pending.")
else:
    print(r2.diagnostics.cache_miss_reason.type)
```

*Ines:* Why check for `None` twice?

*Tomas:* They mean different things. On a turn that referenced an earlier response, a `None` diagnostics value means no divergence was detected. A diagnostics object whose `cache_miss_reason` is `None` means the comparison had not finished. Only the last branch has a reason to read, through `.type`.

*Ines:* Suppose we changed two things between requests.

*Tomas:* The API rebuilds a fingerprint for the new request, compares it with the stored one, and describes the first point where they diverge. The result is about that earliest difference.